**Q: I assumed Reversia was built on Claude from day one. Is that so?**

No. The first version of Reversia, the Shopify store translation platform, used a conventional machine translation engine. Anthropic's case study on the company describes two quality problems with it: the output was overly literal, and the engine produced significant errors when processing HTML content.

Speed was a problem too. Launching a new language still took two to three weeks of manual work, spent coordinating translations, verifying internal links and checking that nothing was missed. Claude came later, after the team decided to rebuild the translation layer on a large language model and benchmarked multiple providers.